A research lab keeps finished measurement files in an archive folder. Jonas wants Claude to consult them while writing analysis code, and he wants the originals left untouched.

Claude Desktop on 3P (third-party) offers a read-only mode for entries in `allowedWorkspaceFolders`, its managed list of folders that Claude can use:

```json
{
  "allowedWorkspaceFolders": [
    { "path": "~/archive", "mode": "ro" }
  ]
}
```

With `ro`, Claude can view the folder but not change it. In Code, however, the mode mostly limits file tools. For sessions on the device, file tools cannot change the folder, but shell commands can. Over SSH or in WSL, shell commands are partly limited only where Claude Code's sandbox runs, and nothing is enforced on Windows hosts.

Because the archive must not change, Jonas protects it with operating system permissions rather than relying on `ro`.